Roughly 20 to 25 bullet points is the suggested size for a company-wide newsletter that Claude writes to summarize a week or month. Because the update goes out over Slack and by email, it should be easy to read in both places. That length and that delivery constraint come from company-newsletter.md, a guide in the internal-comms skill of Anthropic's anthropics/skills GitHub repository.